**Q: A friend told me Claude Duet is a phone-only thing. I'm new to all this and mostly work in a web browser. Am I out of luck?**

Your friend is mistaken about it being limited to phones. Claude Duet, the app where Claude acts as a proactive agent, can be used on claude.ai. It can also be used as a standalone app on iOS and Android. Anthropic named these options when it announced the research preview on October 21, 2026. Getting in is a separate matter: the preview is for Pro, Max, and Ultra plans, and access is by waitlist, starting in the US.